**Which header values accompany a Create a Vault call**

When creating a vault, the Managed Agents beta resource that stores credentials for agents during sessions, the Claude API's example requests send the same three header values on the Claude API, on Claude Platform on AWS and on Google Cloud (Anthropic managed). The JSON body is declared with `Content-Type: application/json`, the version is given as `anthropic-version: 2026-10-21`, and the beta is named with `anthropic-beta: managed-agents-2026-04-01`.